**The wait tool and still-running results: both outside the runner**

The wait tool is part of async tools, the Messages API feature that lets Claude work on while a slow tool runs. The beta SDK tool runner doesn't recognize it. A call to it is answered with the runner's error for an unknown tool, for example `Error: Tool 'wait' not found`. The other half of the flow is missing as well, since a tool function under the runner has no way to return a result stating that the tool is still running. Async tools need a loop that you write yourself.